**Connection failed** is what the Claude Console displays when the check on a customer-managed encryption key (CMEK) doesn't pass on Claude Platform. The check runs when you click **Verify** next to a key you've added in the **Encryption keys** list, and a passing check shows **Connected** instead. For a Google Cloud KMS key, verification fails unless the key has the label `anthropic-org-<ORGANIZATION_UUID>` set to `true`, with your Anthropic organization ID in lowercase.